For a pub quiz app, a developer generates answer explanations with the Claude API. While retesting a question about a bridge, she notices that the opening year differs from the one she got yesterday, though the prompt is unchanged. She wonders whether that difference can be put to use.

It can, under the name Best-of-N verification. The method is to run Claude through the same prompt multiple times and compare the outputs. Inconsistencies across them could indicate hallucinations, meaning text that is factually incorrect or inconsistent with the given context.

In her app, that might mean sending each prompt five times, a number she picks herself, and comparing the years and names in the replies. Questions whose runs disagree go to a person for checking. Like Anthropic's other techniques for this problem, the approach reduces hallucinations but does not eliminate them, so critical facts still need validation.